Can these agents safely share a single sandbox, with the same files and the same vault credentials? Can they all run in the organization that runs the session? Ask both questions about sandbox code that uses the Claude API to pass work between agents. When either answer is no, move the call another way, for example to a custom tool or to your own servers. When both are yes, the calls from that `limited` sandbox in Claude Managed Agents (beta) can be replaced with multiagent orchestration.